Secure credential storage in Claude Code keeps API keys and tokens in a location that depends on the operating system. On macOS they are stored in the Keychain when it is available. On Linux they are stored in a file with mode `0600`. On Windows they are stored in a file that inherits the access controls of the user profile directory.